# Worked Example: Five Support Tickets, With and Without Compaction

A Claude Cookbook tutorial published November 24, 2025 ran a customer service agent on `tool_runner` in the Anthropic Python SDK. The agent processed 5 support tickets twice: once as a baseline, and once with SDK-based compaction, which replaces the conversation history with a summary when token usage passes a threshold.

| Metric | Baseline | With compaction |
|---|---|---|
| Input tokens | 204,416 | 82,171 |
| Output tokens | 4,422 | 4,275 |
| Total tokens | 208,838 | 86,446 |
| Compactions | N/A | 2 |

The difference was 208,838 − 86,446 = 122,392 tokens, or 58.6%. Nearly all of it came from input tokens.

**Why a 5k threshold fits.** Thresholds of 5k to 20k tokens are meant for iterative tasks with clear boundaries and for sequential entity processing, where frequent compaction keeps accumulated context minimal. Tickets match that shape. Each one generates substantial tool results, but they do not depend on each other, so the knowledge base searches for Ticket A are not needed for Ticket B.

**What the summary should keep.** Because the detailed results are discarded, the summary must hold what later turns rely on. The `summary_prompt` key of `compaction_control` accepts a custom prompt for this. The tutorial's customer service prompt asks for each completed ticket's ID, customer name, category, priority, team and brief outcome, then progress status and next steps, all wrapped in `<summary></summary>` tags.

This SDK-based method is useful for older models or a cheaper summarizing model; Opus 4.6 users are pointed to server-side compaction.